`async_tools` is the session setting that turns on async tools, the beta Claude Managed Agents feature that lets an agent continue working while its tool calls run. You set it when you create the session, and it applies to that one session. The value that enables the feature is an object whose `type` is `enabled`, shown here as the relevant JSON field:

```json
{
  "async_tools": {"type": "enabled"}
}
```